**After creating a workspace by API, must I list all workspaces to get its ID?**

*I want to provision a workspace and put an engineer in it within one Python run.*

No lookup is necessary. With the Claude Admin API, `workspaces.create` returns the workspace object, and its `id` is what `workspaces.members.add` takes as the first argument:

```python
ws = client.beta.organization.workspaces.create(name="Production")
client.beta.organization.workspaces.members.add(
    ws.id, user_id="user_...", workspace_role="workspace_developer"
)
```

The engineer is named by `user_id`, the member ID with the `user_` prefix. Their role inside the workspace goes in `workspace_role`, here `"workspace_developer"`, which is spelled differently from the `role="developer"` used for organization invites and member updates.